Does your Claude Console organization already have access to self-hosted Claude Managed Agents? If it does and you belong to it, sign in to the Claude Console and switch over to that organization. If it doesn't, access has to be requested, and the people to contact for that are your Anthropic account team.